Safety and language ability were two of the reasons an AI reading company gave for choosing Claude, with no model version specified. On safety, its Chief AI Scientist, Ran Liu, pointed to Anthropic's priority on safety and accuracy in its models. On language, Liu said, "Claude has consistently performed well with language tasks, making it well-suited for the dialogues that power comprehension tutoring in Amira." Both statements appear in Anthropic's case study on Amira Learning, which calls safety equally important in the selection process.